Before a migration, Kofi audits a mixed fleet of Macs and Windows machines. He finds a profile for the desktop app on every Mac and a per-user registry policy on some PCs, and he wonders which of these he must clean up.

The question matters because Claude Code ignores the Enterprise Admin Console of a Claude Desktop third-party (3P) organization on a computer that has Claude Code managed settings, unless they name the organization. Those managed settings are a `managed-settings.json` file, an MDM profile on macOS, or a registry policy on Windows.

Two things don't count. One is the configuration profile deployed for Claude Desktop. The other is a registry policy under `HKCU`. When a developer signs in to the organization from Claude Code, the sign-in replaces that `HKCU` policy's settings, with one exception: its retention period, `cleanupPeriodDays`, isn't replaced.